**Is an in-memory flag like "already stripped" good enough for removing thinking from the tail we keep after client-side compaction? Model is Claude Fable 5.1.**

A flag that lives only in memory is lost at a restart, so no. Under preserved thinking, the Claude API checks Claude Fable 5.1's replayed `thinking` blocks against the history you send, so that history must be the same bytes on every later request, restarts included.

Make the strip a deterministic function of the stored compacted transcript: every assistant turn older than the compaction boundary goes out without thinking. If your harness instead re-derives the transcript from a store that still holds the thinking, it needs a recorded marker to arrive at the same result each time.